A game studio founder is hiring an outside art team. She is bringing characters she designed years ago, the team is bringing its own tools, and she wants to know who will own what when the project ends.

Her lawyer can run the agreement through /review-contract, a skill in the legal plugin of Anthropic's knowledge-work-plugins repository. On intellectual property (IP), the skill says each party should retain ownership of its own pre-existing IP. It also tells Claude to review ownership of IP developed during the engagement, work-for-hire provisions and their scope, and license grants by scope, exclusivity, territory and sublicensing rights. Open source considerations are on the list, as are feedback clauses, which grant rights in suggestions or improvements. The skill does not provide legal advice, so the lawyer should verify its conclusions before the studio relies on them.